An agency ships the same survey-analysis tool to several clients, and each deployment reaches Claude through a different provider. The lead developer would like to write one savings plan and apply it everywhere.

Feature availability varies by platform, and a cost lever such as prompt caching or batch processing is on the table only where the feature behind it is offered. For that reason, a Claude cost audit establishes the target platform during scoping, before levers are ranked. The code may target:

- the first-party Anthropic API
- Claude Platform on AWS
- Claude Models on Google Cloud (Anthropic managed)
- Bedrock
- Vertex
- Foundry

The developer identifies which of these each client's deployment uses and filters that client's candidate levers accordingly. In the `/claude-api cost-optimize` workflow, the answer comes from the request or the repository if they show it, and from the developer if they do not.